For a year, a recipe-publishing site has run its editing pipeline in one Claude Platform workspace. The developer now wants to bring in the company's own Google Cloud key and assumes it will also cover everything already stored in that workspace.

That assumption is wrong for customer-managed encryption keys (CMEK) with Google Cloud KMS. Existing data stays under Anthropic's key. On Claude Platform, CMEK needs a workspace that retains data, and a new workspace is the ideal choice for that reason. The developer should prepare a new data-retaining workspace for the editing pipeline before starting the setup. The same prerequisite applies on Claude Models on Google Cloud (Anthropic managed).

Claude Enterprise has a different item to prepare. Some features turn off or change with CMEK there, so an organization on Claude Enterprise should know which ones before it begins.